**Q: Scale of Presien's monitoring with Claude?**

A: Thousands of machines and millions of data points, monitored 24/7. Anthropic's case study on Presien lists this among the company's results with Claude, describing the monitoring as autonomous, with no manual review required. Presien is a physical AI company whose computer vision models run directly on heavy machinery at construction and mining sites. Claude connects to that worksite data through MCP servers as part of /loop, Presien's agentic intelligence platform, which reasons over the data around the clock.